The Compliance API's Delete project endpoint, available only to Claude Enterprise organizations, is designed to delete a project in the new projects experience along with its remote sessions, and any session that is running stops. Its coverage of those sessions is not total, however. Some of the project's remote sessions can remain after the call, so a successful delete does not show that each one was removed.